"Use when a customer mentions a stain." That single line is how a developer at a laundry pickup service introduced his packaged garment-care instructions to Claude. It names a trigger but never says what the package produces.

In an Agent Skill, this line is the `description` field in the frontmatter of `SKILL.md`. It must include both what the Skill does and when Claude should use it, so a trigger alone falls short, and so would a bare capability such as "Writes care notes." The description is also the text that appears with the Skill's name in the system prompt at startup, before Claude reads the rest of `SKILL.md`.

His rewrite covers both halves:

```markdown
---
name: garment-care-notes
description: Writes treatment notes for laundry staff based on fabric and stain type. Use when a customer mentions a stain or a delicate garment.
---
```